**Q: Total beginner here. In an MCP server, where does the code that actually does a tool's work go?**

It goes in the tool execution handler, the part of a Model Context Protocol (MCP) server that is responsible for executing the logic of each tool. In the weather server tutorial for the TypeScript MCP SDK 2.0.0 or higher, the handler is the async function passed as the last argument to `server.registerTool()`. For the `get_alerts` tool, it uppercases the state code, calls the National Weather Service API and builds the list of alerts. In this simplified version, `server` is an `McpServer` instance and `z` is imported from `zod/v4`:

```typescript
server.registerTool(
  "get_alerts",
  {
    description: "Get weather alerts for a US state.",
    inputSchema: z.object({ state: z.string().length(2) }),
  },
  async ({ state }) => {
    // The handler: the tool's logic runs here
    const stateCode = state.toUpperCase();
    const text = `No active alerts for ${stateCode}.`;
    return { content: [{ type: "text", text }] };
  },
);
```